**One-off operator notes that shouldn't linger**

Some instructions matter only for Claude's next step, such as citing the failing test by name. Sent as plain system messages, they have to be left in place and they never clear, so they accumulate. To have the note expire, mark it and include the beta header `mid-conversation-system-clear-at-2026-08-21` on the Claude API request:

```json
{
  "role": "system",
  "clear_at": "next_user_message",
  "content": "Name the failing test in your reply."
}
```

A message of this kind is called a turn-scoped system message, and it is a beta feature.